Product descriptions reach the Pinecone index a hundred at a time in the Claude Cookbook's February 2024 Python notebook on retrieval-augmented generation with Claude and Pinecone. Each group is embedded with Voyage's `voyage-2` model and inserted before the loop moves on. The descriptions being stored are marked with the input type `"document"` in the call to the Voyage client `vo`. The group size lives in a variable named `batch_size`:

```python
batch_size = 100  # how many embeddings we create and insert at once
res = vo.embed(descriptions_batch, model="voyage-2", input_type="document")
```